**Q: Which expirations can actually take down a Claude Enterprise MCP tunnel? Just the TLS cert?**

Three credentials can, and any single one is sufficient. Requests through the tunnel fail once the tunnel stack's connect token, its server certificate, or its certificate authority (CA) has expired. A valid server certificate doesn't help if the connect token has lapsed, and the reverse holds too.

Put a reminder in place for each credential that applies to you. The connect token applies to every certificate option. What you do about the server certificate and the CA depends on whether your install uses the setup token, "Your own CA", or "Your own server certificate" option, so confirm which one you chose before writing the reminders.